The project-artifact plugin from Anthropic updates a published project status page when the user says "refresh the artifact" in any later session. It remembers both the project's sources and the URL where the page was published. On a refresh, it gathers live state again, redeploys the page to the same URL, and answers with a short summary of what changed.